Members can hear about one decision twice when an internal admin tool sends its own message after approving or denying a Claude Enterprise spend limit increase request. The second message is Anthropic's email, which goes to the member by default on both approval and denial. To leave notification to the internal tool alone, pass `suppress_notification: true` on the Spend Limits API approve or deny call, and that email is not sent.